Teams moving to Claude Fable 5.2 may want requests to keep working while their harness still edits earlier turns, the system prompt or the tool list. The Claude API lets them opt in to having mismatched `thinking` blocks discarded in place of the default 400 error from the preserved-thinking check. Because the underlying edits continue and reasoning disappears unnoticed, the migration guide for Claude Fable 5.2 calls this option, `drop_block`, a stopgap.